To keep responses fast, a sports-highlights clipping service puts raw agent notifications on a queue and checks their authenticity when a worker is free, sometimes twenty minutes later. Those delayed messages all fail the check, although the secret is correct.

The cause is a freshness limit in the verification helper for Claude Managed Agents webhooks (beta, on the Claude API and Claude Platform on AWS). Every Anthropic SDK except C# has this helper, named `unwrap()`, or `Unwrap()` in Go and `verify()` in Rust. In one step it verifies the signature and parses the event, and it reports an error if the signature is invalid or the payload is more than 5 minutes old. Calling it when the request arrives and queuing the parsed event avoids the limit.

Anthropic's own retries aren't rejected as stale, because the `webhook-timestamp` header is regenerated for each retry.